Kenji wants a script to turn down certain permission requests in Claude Code so that he doesn't have to answer them by hand. He copies the guard that works on his `PreToolUse` hook, which exits with code 2, and attaches it to `PermissionRequest`. Nothing gets denied.

Hooks are commands that Claude Code runs automatically at lifecycle events, and exit code 2 blocks the action on many of them. `PermissionRequest` isn't one of those events: Claude Code doesn't read exit 2 as a decision there. The hook has to deny through the JSON `decision` object instead.

Kenji rewrites the script to exit 0 and print only that JSON object to stdout. Separately, setting `"onFailure": "block"` (Claude Code v2.1.295 or later) makes a failure of a `PermissionRequest` hook deny the request.